# Refactoring Log: Cutting Cache Writes in a Claude Research Agent

A literature-survey system on the Claude API uses a coordinator agent and several workers over one large document collection. Input cost dominates its bill. Prompt caching reuses a byte-identical prefix up to a `cache_control` breakpoint, and this log records what was examined.

**Entry 1: parallel searches, left unchanged.** The coordinator issues 30 search calls at once, which looked like a threat to the lookback window, the limit of 20 positions that a breakpoint walks backward to find an earlier entry. It is harmless: on the Claude API, consecutive `tool_use` blocks count as one position and consecutive `tool_result` blocks as one more.

**Entry 2: sequential citation chasing, fixed.** Following references one call at a time added more than 20 positions in a single turn. The next request's breakpoint could not reach the earlier entry and missed with no error. Turns containing many text or image blocks carry the same risk. An intermediate breakpoint now goes in every ~15 positions. Marking a block within 20 positions of the previous turn's last cached block would also have worked.

**Entry 3: worker prompts, unified.** Six workers each wrapped the collection in slightly different wording, so six entries were written and no worker read another's. They became fewer lanes over one byte-identical prefix. A single worker making six sequential passes was the alternative.

**Entry 4: launch order, staggered.** Identical prefixes were not enough, because an entry becomes readable only once the first response begins streaming, and simultaneous requests all paid full price. One request now goes first. After its first streamed token, without waiting for the complete response, the others start and read what it wrote.